A restaurant-reservation bot occasionally needs to tell Claude, for one reply, that the terrace is closed for rain. Its request code doesn't send the beta header `mid-conversation-system-clear-at-2026-08-21`, so self-clearing reminders (system messages with `clear_at: "next_user_message"`) aren't available to it.

The fallback on the Claude API is an ordinary system message, appended after the newest user message:

```json
{
  "role": "system",
  "content": "The terrace is closed for rain."
}
```

This message never clears. It has to be left in place, since on models with preserved thinking deleting or rewording it invalidates the thinking that follows. Each further reminder adds to the pile, so the bot should send one only when something has changed.

If the bot runs on a model that accepts no system messages in the conversation, the reminder goes in a text block of the user message instead.